**Q: I wrote an Agent Skill, tried it on one prompt, and it looked fine. Isn't that enough testing?**

One good result shows that the skill can work, and it leaves three questions open. Does the skill hold up across varied prompts? Does it survive edge cases? Is the output actually better than what the agent produces with no skill at all?

Structured evaluations, usually called evals, answer those questions for Agent Skills. You run the skill against a set of test cases and look at the results. Evals also give you a feedback loop: what you learn from one pass guides your next changes, so you improve the skill systematically. This approach is called eval-driven iteration.